**Not missing the start of an agent's reply in Claude Managed Agents**

Events that happen before a session's stream is open never arrive on that stream, so a Python client that sends its message first can lose the earliest ones. The fix is to connect, send within the open connection, and read afterwards. This ordering of the beta `events.stream` and `events.send` methods is called stream-first.

```python
with client.beta.sessions.events.stream(session_id=session.id) as stream:
    client.beta.sessions.events.send(
        session_id=session.id,
        events=[{
            "type": "user.message",
            "content": [{"type": "text", "text": "Review the auth module"}],
        }],
    )
    for event in stream:
        print(event.type)
```